On most turns of a long Claude chat, the top-level usage numbers can be trusted even with threshold compaction (Messages API beta `compact-2026-01-12`) enabled. Passing a previously generated summary back in its `compaction` block adds no further compaction cost. The exception is the turn on which input tokens reach the trigger and a new summary gets written. That turn, and only that kind of turn, is identifiable by a `compaction` entry in `usage.iterations`.